A postdoc in a neurobiology lab has a promising project idea written up, but she has no organized way to judge what could sink it. Anthropic's knowledge-work-plugins GitHub repository includes the Bio-Research plugin, and within its scientific-problem-selection skill, Skill 2 addresses her situation. Skill 2 is titled Risk Assessment and Assumption Analysis. It helps scientists systematically identify, quantify and manage project risk through rigorous assumption analysis, meaning that they list what must be true for the project to work and score each item. The skill does not start from a blank page. It builds directly on the Problem Ideation Document from Skill 1, so the postdoc would bring the biological question, the technical approach and the novel element that she set down there. The plugin can be used with Cowork or installed directly in Claude Code.